**Where `CLAUDE_RUNNER_CORRELATION_ID` comes from in Claude Code**

The `spawn-runner` hook can be handed an identifier chosen by the caller, such as `build-4821`, under the name `CLAUDE_RUNNER_CORRELATION_ID`. This applies when a cloud session is created on a self-hosted environment through `--environment`, on Claude Code v2.1.328 or later. The value is supplied by the CLI flag `--correlation-id <id>`:

```bash
claude -p "Run the build" --environment ccpool_abc123 --correlation-id build-4821
```